**Comparison: setting versus removing a Plugin installation setting**

Two beta endpoints in the Claude API modify the installation settings of an organization-owned Plugin. An installation setting says which members the Plugin is for, and all the endpoints that list, set or remove these settings live under `/v1/organizations/plugins/{plugin_id}/installation_settings`. The two that modify settings have the same path and are told apart by their HTTP method.

| | Set Plugin Installation Setting | Remove Plugin Installation Setting |
|---|---|---|
| Method | `POST` | `DELETE` |
| Path | `/v1/organizations/plugins/{plugin_id}/installation_settings/{target}` | `/v1/organizations/plugins/{plugin_id}/installation_settings/{target}` |
| Action | Sets or changes an installation setting | Removes the Plugin's own installation setting |
| Scope | The whole organization or one RBAC Group | The whole organization or one RBAC Group |
| Applies to | An organization-owned Plugin | An organization-owned Plugin |

What they have in common is the address and the scope. Both paths carry `{plugin_id}` and end in `{target}`, and both operations work on a setting for either the entire organization or a single RBAC Group.

Where they part is the effect. A `POST` leaves a setting in place for the chosen scope, whether it is being set or being changed. A `DELETE` takes away the Plugin's own setting for that scope.

The choice between them follows from the goal. To give an RBAC Group or the organization a setting, or to alter the one it has, send the `POST`. To drop the Plugin's own setting for that group or for the organization, send the `DELETE`.